**Skills from MCP servers in Claude Code**

Skills from MCP servers are a beta feature that arrived in version 2.1.332 of Claude Code, Anthropic's agentic coding tool. A skill supplied by an MCP server is listed in the `/` menu under the pattern `server:skill`, with the server's name before the colon and the skill's name after it. Skills that do not come from an MCP server were not renamed and keep the names they already had.